Fixing the agent is only the start when an archived subagent or a retiring or retired model threatens a cron-scheduled deployment in Claude Managed Agents (beta). After the subagent is removed or replaced, or the model changes are made, the deployment still holds the old agent version. A deployment update that repeats the agent's ID in `agent` (`Agent` in C# and Go) moves it to the latest one. Last, a deployment that was paused needs an unpause, which in the Python SDK is `client.beta.deployments.unpause(deployment.id)`.